`small-business/shared/voice-profile.md` is a shared file in the Small Business plugin, which Anthropic publishes in its knowledge-work-plugins repository on GitHub. The file stores the business owner's writing voice as a voice profile, a record of how that person actually writes. The voice is learned once from real samples of the owner's writing, and every skill in the plugin that writes anything in the owner's name reuses it.